The live progress pane of the code-modernization plugin for Claude Code is laid out in a fixed order from top to bottom:

1. the system and the way it is being modernized
2. the steps done
3. what the code is made of and how much of it is done
4. the map
5. the phases of the plan
6. the modules built so far
7. the **Next** command with its buttons
8. what needs attention
9. **Session**, which shows what Claude is doing right now